**Placing code in the Anthropic Python SDK**

Someone opening a file in `anthropics/anthropic-sdk-python` should meet the classes they were looking for first and the small internal helpers last, because the repository's CLAUDE.md asks for files to be ordered by importance. A related rule decides which file code goes into. Once more than one tool depends on a piece of code, a private class in a single tool's file is the wrong home for it, and it goes in a shared module such as `lib/tools/_files.py`.